A pop-up retail analytics company signs clients for a single season. Its developer imagines a pool of dedicated workspaces: when the winter client leaves, rename the workspace and hand it to the spring client.

Pooling breaks under Enterprise Frontier Safeguards (EFS) on Claude Platform. A workspace linked to a customer, through that customer's user profile, keeps its customer: the link can't be changed or removed. If the spring client's traffic ran through the winter client's workspace and user profile, the spring client's safety data would go to the winter client's bucket and key.

Each customer therefore gets a workspace and user profile used for them alone. For the spring client, the developer onboards the customer, waits for Anthropic to approve the user profile, connects their bucket with that profile set, and creates a new linked workspace.